**Q: Once I've chosen my past M&A deals, which details do I collect on each, and where do I find them?**

For precedent transactions analysis, the valuation reference of the initiating-coverage skill in Anthropic's anthropics/financial-services repository asks for five things per deal:

- The transaction dates, both announcement and close.
- The acquisition price and structure (cash, stock or mixed).
- The target's financials at the time of the transaction.
- The strategic rationale and synergies.
- The control premium paid.

It points to three kinds of places to look: SEC filings (S-4, 8-K and proxy statements), press releases and investor presentations, and M&A databases such as CapIQ, FactSet and Bloomberg.